The lbo-model skill in the model-builder plugin of Anthropic's financial-services GitHub repository has a verification checklist for completed LBO (Leveraged Buyout) models. It requires that parts which must balance, such as Sources/Uses and Assets/Liabilities, balance exactly. Plug items, meaning the figures computed as the difference that makes two totals equal, must be calculated correctly as the balancing figure. If the model includes a balance sheet, Assets must equal Liabilities + Equity, beginning balances must equal the prior period's ending balances, and a check row must be included and show zero.